**We uploaded a new version of our sales plugin, and members still seem to be on the old one. How can I tell from the API whether it's being held back?**

Read the plugin through the Plugins API (Claude Enterprise organizations only) and compare three fields:

```json
{
  "served_version_id": "pluginver_01Km7tL4pR9xF5sU2zV3jP6q",
  "served_version_pinned": true,
  "latest_version_id": "pluginver_01Jd5sK2nQ8wE4rT6yU1iO3p"
}
```

Here `served_version_pinned` is `true` and the two IDs differ, so the plugin is pinned to an earlier version. The version in `served_version_id` is the one members get. The newer one, in `latest_version_id`, is stored but not served. Changing the served version, to promote or to roll back, goes through `POST /v1/organizations/plugins/{plugin_id}` and needs the `write:plugins` scope.